Direct query mode of the policy-monitor skill, in the privacy-legal plugin of Anthropic's anthropics/claude-for-legal repository, handles a described new practice. Claude is instructed to load the current policy commitments and the actual policy document, parse the proposed practice, and diff it against the policy on six points: data categories, purposes, third parties, retention, user rights and disclosure. The output sorts items into covered, missing or conflicting, supplies suggested language for each gap, and includes a timing recommendation.